`BetaTelemetryDestinationDeliveryHealth` is an object in the Claude API's beta Telemetry Destinations endpoints that holds the most recent delivery results the API records for a telemetry destination (a registered OpenTelemetry destination). A related object, `BetaTelemetryDestinationSignalDeliveryHealth`, holds the most recent results for one signal of a destination. In both objects the values can lag behind the latest deliveries.